Developers who call the Claude API through AWS Bedrock from TypeScript or JavaScript and want fuller usage details can read the guide for the main Anthropic TypeScript SDK in the GitHub repository `anthropics/anthropic-sdk-typescript`. That guide is relevant to Bedrock users because their library is an extension of the main one: `@anthropic-ai/sdk` is the base, and `@anthropic-ai/bedrock-sdk` (the Anthropic SDK for AWS Bedrock) extends it.